To see the text of one particular memory in a Claude Managed Agents memory store, the public-beta collection of files that persists across sessions, a developer needs its ID and the store's ID. No `view` argument is needed, since a single read already uses `view="full"` and returns the content; that parameter is chiefly relevant when listing. The Python SDK call is `memories.retrieve`, and `mem.content` holds the result:

```python
mem = client.beta.memory_stores.memories.retrieve(memory_id, memory_store_id=store.id)
text = mem.content
```